A product manager at a scheduling-app company has been asked to ship the app in six languages. She is looking for a tool where translators, developers and automated translation can work in one place, and a colleague mentions Lokalise.

Lokalise is a localization platform, founded in Europe, that helps global software teams deliver content in multiple languages. It does this by combining three things: automation, AI orchestration and collaboration. Orchestration here means that the platform compares translations from several large language models and selects the best one.

Her next question is which AI is involved. According to the Lokalise case study on claude.com, the company uses Claude, through the Claude Platform, to power its AI translation engine. The case study describes the outcome as higher quality translations with less need for manual editing.